Exit EBITDA for a private equity deal is calculated from growth assumptions, and it sits beside two other exit inputs: the hold period, measured in years, and the exit multiple, stated as EV / EBITDA (enterprise value divided by EBITDA). Five operating assumptions are collected as well, namely annual revenue growth, the trajectory of EBITDA margin, capex as a percentage of revenue, changes in working capital and the schedule of debt paydown. Claude gathers both groups when it follows returns-analysis, a skill in Anthropic's GitHub repository anthropics/financial-services.